Noor's company requires approval for every shell command Claude runs. She starts a deployment script review on a macOS build host on Friday, closes her laptop, and wonders whether an approval request will still be there on Monday.

It can be. In a Claude Desktop SSH remote session, a call to a tool that `builtinToolPolicy` sets to `ask` by its bare name, such as `Bash`, waits up to a week while Claude Desktop is disconnected and then fails. Before Claude Desktop 6.6395.0 the wait was 10 minutes.

On a Linux or macOS host, Noor gets the approval prompt when Claude Desktop reconnects after device sleep or a dropped SSH link. She should let the laptop sleep and avoid quitting: if the user quits and reopens the app during the wait, the call is refused.